The `block.type == "text"` check is how the Claude Cookbook guide "Text to SQL with Claude" (September 23, 2024) picks the reply text out of a Claude API response in Python. The guide calls `claude-sonnet-5-5` and notes that current models may return a leading thinking block, so `response.content` can start with something other than text. The expression keeps only the text blocks, joins their `text` values, and trims surrounding whitespace:

```python
"".join(block.text for block in response.content if block.type == "text").strip()
```

`response` is the object returned by `client.messages.create`.